**A coworker told me a session in Claude Desktop's Code tab can now send 20 messages to my other sessions before it waits for me. Is that the right number?**

Your coworker has it right. Claude Code 2.1.321 raised the limit from 10 to 20. The count covers messages that a Claude Desktop Code tab session sends to your other sessions, and once it reaches the limit, the session waits for you to type again. Before 2.1.321 that pause came after 10 messages, so the release doubled the allowance.